`gradle run`, `php quickstart.php` and `cargo run` are three of five commands that execute the Claude API quickstart programs for the Anthropic Java, PHP, Ruby and Rust SDKs. Java has two of the five, one for each build tool, and the Maven form names `QuickStart` as the main class. The Rust command expects the program in `src/main.rs`.

```bash
gradle run                                        # Java with Gradle
mvn compile exec:java -Dexec.mainClass=QuickStart # Java with Maven
php quickstart.php                                # PHP
bundle exec ruby quickstart.rb                    # Ruby
cargo run                                         # Rust
```